**`workspace:developer`: leave the default alone**

`workspace:developer` is the scope that an operator service account's federation rule has by default, and a Linked billing back end (Claude Platform, beta) should keep it. With it, the back end can create user profiles, check whether customers are linked, and unlink them. Don't add `org:admin` to the rule: that scope covers the whole Admin API.